GitHub Enterprise host registration, the step that makes a host such as a GitHub Enterprise Server instance known to your Claude organization for Claude Tag, isn't fully self-serve. Begin with the Claude Code GitHub Enterprise Server guide, which covers creating and registering the GitHub App. If the guide doesn't carry you all the way through, raise the registration with your account team.